**Q: My notes say Jarred Sumner had a talk about Bun and Rust on the Code w/ Claude 2026 Tokyo schedule. Have I got that right?**

Your notes are correct. Jarred Sumner of Anthropic was scheduled to present "Rewriting Bun in Rust" at Code w/ Claude 2026 Tokyo. The agenda placed it on the Founder stage from 15:30 to 16:00 Japan Standard Time (JST). Its slot overlapped the end of the workshop "Agent Battle: Mine the most diamonds in 45 minutes", which was set for 15:00–15:45 JST, and the start of the closing reception, listed for 15:45–18:00 JST.